**Starting the first turn without waiting for a remote MCP server**

Sometimes a Claude Agent SDK session begins its first turn with a Model Context Protocol (MCP) server's tools already on hand, yet without pausing for that server to connect. This applies to servers reached over HTTP or SSE, and it holds even when such a server provides the `permissionPromptToolName` tool. What makes it possible is a cached tool list, which supplies the tools that the turn starts with.